`sharescreen` is the Zoom RTMS event on which screen share data arrives. It is separate from regular video, a point that the Zoom plugin for Claude stresses in its RTMS media-types reference. Screen share uses msg_type 16, whereas video uses msg_type 15 and is delivered on the `video` event. The plugin's example handler for shared screens looks like this:

```javascript
RTMSManager.on('sharescreen', ({ buffer, userName, timestamp }) => {
  saveScreenCapture(buffer);
});
```